**How to install project dependencies for Claude Tag sessions**

Every Claude Tag session, such as a code task started in a Slack channel, runs in an isolated sandbox that ships with a standard set of preinstalled tools. Follow these steps when a project needs more, such as a specific language runtime or a database client.

1. **Choose where the install belongs.** If every session in a channel needs the tool, an admin adds the install commands to the setup script of the environment that the channel's sessions run on. If only one repository needs it, put the commands in that repository's `CLAUDE.md`.

2. **Word `CLAUDE.md` installs as preconditions.** Claude treats the file as guidance to follow when it starts work that needs it. It isn't an unconditional setup step. Tie each install to the work it supports:

   ```markdown
   ## Setup
   Install the SDK before building or running tests.
   ```

   With this wording, Claude runs the install when a task touches that code. Expect it to repeat, because each session gets a fresh sandbox and the install runs again whenever Claude works in the repository.

3. **Use the standard package manager and its default registry.** Package managers such as `apt`, `pip`, `npm`, and `dotnet` reach their default registries from inside the sandbox. A vendor install script or third-party package source is a weaker choice, since downloads from other hosts can be blocked at the egress boundary, the limit on the sandbox's outbound traffic.

4. **Request a host only when needed.** An Owner or a Claude Tag admin can allow an additional host by adding a domain entry on a bundle, the set of access grants applied to a channel.